**A conversation about choosing the model for a dream**

Two engineers were planning their first dream, the research preview feature of Claude Managed Agents in which Claude reviews past sessions and produces a cleaned-up memory store.

"Which models can I put in the `model` parameter?" Priya asked.

"Four families are represented," Tomas said. "Opus has five entries: Claude Opus 5.6, 5.5, 5, 4.8 and 4.7. Fable has three: Claude Fable 5.2, 5.1 and 5."

"And if I prefer Sonnet or Haiku?"

"Claude Sonnet 5.6, 5.5, 5 and 4.6 are supported. Claude Haiku 5.5 is the single Haiku model on the list."

Priya wanted to know how the choice would show up on the bill. Tomas explained that a dream is billed at the standard API token rates of the selected model, so a dream on Claude Fable 5.1 is charged at Claude Fable 5.1 rates. The input matters as well, he added, since cost rises roughly linearly with the number of input sessions and with their length.

"Where do I see what a run consumed?"

"On the dream resource. Its `usage` field reports the exact totals." He typed a Python example:

```python
dream = client.beta.dreams.retrieve(dream.id)
print(dream.status, dream.usage.input_tokens)
```

Priya mentioned that her reporting service was written in Go. Tomas replied that the field is spelled `Usage` in Go and in C#. He also warned that it keeps changing while a dream is `running`, and might update for a few seconds after a cancellation, so a final count needs a poll until the values stabilize.